**Exact placement of `cache_control` on a cited search result?**

*Inside `citations`? On the inner text? Need the JSON shape.*

Put it on the `search_result` block itself, as a sibling of `citations`. In a Claude Messages API request, a block that is both cached and citable looks like this:

```json
{
  "type": "search_result",
  "source": "https://docs.company.com/guide",
  "title": "User Guide",
  "content": [{ "type": "text", "text": "..." }],
  "citations": { "enabled": true },
  "cache_control": { "type": "ephemeral" }
}
```

The `citations` setting lets Claude reference the guide, and `cache_control` caches the block for reuse across requests. Adding the marker doesn't waive the usual prompt caching rules: minimum cacheable lengths and the feature's other requirements still apply, so check a short result against them.